Placing a tool's definition within a message on the Claude API is a beta capability. It is of interest on preserved-thinking models such as Claude Haiku 5.5, where the set of `tools` is recorded in each `thinking` block's `signature` and changes to it break the match. Redefining a tool under its existing name, or handling a connector that lists its tools again, lacks a natural append-only route unless the beta is used. The beta to enable is `inline-tools-2026-09-15`.